**I've been burned by tools that fake tables with lined-up text. My understanding is that the pitch-deck skill forbids that. Right? And what happens if I forget to include the logo?**

Your understanding is correct. The pitch-deck skill in Anthropic's anthropics/financial-services repository tells Claude to create tables as actual PowerPoint table objects and never to use pipe- or tab-separated text. Arrows and shapes must be PowerPoint objects as well, and the skill points to its `xml-reference.md` file for both. For the logo, Claude inserts the company logo if it is among the task files. When none is available, the skill has Claude flag the gap to the user with this text:

```
[LOGO NOT PROVIDED - please supply company logo]
```